**Q: My repo lives on a network share mounted in WSL, and Claude Code stopped showing what its Bash commands changed in my files. Can I get that back?**

You can, but there's a risk. Claude Code 2.1.359 (January 5, 2027) changed Bash commands to skip the file diff on SMB (`cifs`) mounts on Linux and WSL. The reason was data loss: on those mounts the diff could make `mv` or `git gc` fail and lose files.

If your share is an SMB mount and you still want the diff, set `bashEditDiffEnabled` to true. Weigh that against the failure the change was meant to avoid, since the diff is what could break `mv` and `git gc` on these mounts.